A student who has just cloned the Anthropic SDK for TypeScript hesitates before running its tests, because he does not want them calling real services from his laptop. In the anthropic-sdk-typescript repository the tests talk to one of three stand-ins: the mock server, a mocked `fetch`, or recorded fixtures.

Some tests do call a real endpoint, and `packages/google-cloud-sdk/tests/live.test.ts` is one of them. These are skipped unless `ANTHROPIC_LIVE=1` is set. As long as he leaves that variable unset, running `./scripts/test` passes over the live tests and exercises the rest. A contributor who does want to check behavior against a real endpoint opts in by setting `ANTHROPIC_LIVE=1`.